**`Claude Code on <host> stopped before finishing`**

Claude Desktop shows this message when an SSH host's unattended time limit ends a turn that was still running. The turn is lost, together with its shell commands and background tasks, while the conversation is kept. To carry on, the user selects **Try again** or sends a message. The limit, set on Linux hosts and requiring Claude Desktop 6.6395.0 or later, ends Claude Code engines after a set time with no Claude Desktop connected.